**Why a Claude Desktop registry key in `HKCU` can be ignored**

Claude Desktop on Windows disregards user policy (`HKCU`) as soon as machine policy (`HKLM`) contains any value at all. Splitting a managed profile across the two registry hives therefore leaves the user-policy part unread. An administrator who adds the organization sign-in restriction should write it to whichever hive holds the rest of the profile, as a String value of type `REG_SZ` named `forceLoginOrgUUID`.